"Features of Claude" is a module of the Claude Academy course "Building with the Claude API". Its lessons are Extended thinking, Image support, PDF support, Citations, Prompt caching, Rules of prompt caching, Prompt caching in action, and Code execution and the Files API. Prompt caching takes three of the eight lessons. The module ends with a quiz on features of Claude.